The Deploy on AWS plugin, found in the Claude plugin marketplace, does more than deploy applications. It can also generate AWS architecture diagrams, which its listing describes as validated. The output format for these diagrams is draw.io XML. Diagram generation sits alongside the plugin's other functions: architecture recommendations, cost estimates and deployment through Infrastructure as Code.